**Q: What does the JSON from the Claude Messages API look like? I'm writing a parser and see two null fields.**

Here is an ordinary completed response:

```json
{
  "id": "msg_01234",
  "type": "message",
  "role": "assistant",
  "content": [
    {"type": "text", "text": "Here's the answer to your question..."}
  ],
  "stop_reason": "end_turn",
  "stop_sequence": null,
  "stop_details": null,
  "usage": {"input_tokens": 100, "output_tokens": 50}
}
```

The object has an `id`, a `type` of `"message"`, a `role` of `"assistant"`, and a `content` list of blocks. `stop_reason` says why Claude stopped generating, and `usage` holds `input_tokens` and `output_tokens`. The two nulls are expected: `stop_sequence` and `stop_details` are both `null` in a normal `end_turn` response like this one. You read `stop_sequence` when one of your custom stop sequences fires, and `stop_details` in cases such as a refusal.